**One parser for prompt frames and tool call frames: what changes?**

*Short version please. Inference hooks, Python server.*

Three things change in the tool call frame that Inference hooks (Claude Enterprise only) sends your AI security server:

- `type` is `"tool_call"`.
- Every `tool_use` block has a `tool_info` object saying who runs or provides the tool.
- `messages` contains only the `assistant` message Claude just produced: any `text` blocks plus one `tool_use` block per listed call, in the order the model produced them. The prompt frame sent before that model call already carried the earlier conversation.

Index from the end, because the protocol may later put earlier messages in front:

```python
if frame["type"] == "tool_call":
    latest = frame["messages"][-1]
    calls = [b for b in latest["content"] if b["type"] == "tool_use"]
```